Lena hard-coded the name of a Model Context Protocol (MCP) add-on across several services. Hearing that it is graduating to a more mature level, she books a sprint to rename it everywhere, recalling an older rule about new names for incompatible changes.

She can cancel the rename. SEP-3392 (Extension Lifecycle, created 2026-09-25) replaced the SEP-2133 rule that every breaking change to an extension MUST use a new identifier. An extension's identifier is now fixed when the extension is created and does not change when its stage changes, for instance from Experimental to Beta or from Beta to Stable.

What Lena should read instead is the compatibility statement. An extension specification MUST state which protocol revisions each of its revisions applies to, which tells her the revision that matches the core protocol revision her services use.